An IP specialist at a design agency gets a message from a colleague saying a rival has copied the agency's icon set. He has not looked at the rival's page, yet he wants to file a complaint straight away.

The good-faith-belief step of the takedown skill, in the ip-legal plugin of Anthropic's claude-for-legal repository, would pause him. A DMCA notice must state a good-faith belief that the use is unauthorized, and Step 4 of `/ip-legal:takedown --send` checks whether the sender has:

- confirmed the work is theirs, or that they have takedown authority via exclusive license;
- confirmed the use is not licensed, with no prior deal, implied license or covering Creative Commons grant;
- considered fair use;
- reviewed the accused content directly, not just a report about it.

Yes on all four makes the belief colorable. A no on any means pause, and he currently fails the fourth.